A documentary researcher records most of her interviews with Plaud and now has weeks of audio behind her. She remembers that one fisherman said something useful about harbor repairs, but she cannot say which day it was, and she would like to ask Claude about her recordings instead of replaying them.

The Plaud plugin is meant for this. It is listed in the Claude marketplace at claude.com/marketplace/plugins/plaud, where its purpose is given in one line: "Search and extract insights from your Plaud recordings." It works by connecting a user's Plaud AI voice recordings to Claude, so her own recordings become material that she can search and draw findings from in a conversation. To set it up, she opens the Plaud page in the marketplace and selects Add to Claude, which opens in a new tab.